A proposal in Ingrid's Model Context Protocol (MCP) working group is drifting toward acceptance because nobody has spoken up. She and a few others would prefer an explicit count of who supports it.

The mechanism is a formal vote, the second decision step in an MCP working group after lazy consensus, the period in which silence counts as consent. A vote is triggered when a WG Member (a sustained contributor holding that tier) blocks during the lazy consensus period, when a Lead requests one, or when three or more WG Members request one.

If Ingrid is a WG Member, she can file a block, which must be a documented objection proposing alternatives or clear criteria for resolution. She can also join with two other WG Members to request the vote, or ask a Lead to request it.